A podcast network's Java back end asks an agent to draft show notes, then checks the session's event history on a ten-second timer to see whether anything new has appeared. Producers want to watch the draft arrive as it is written.

Claude Managed Agents can push a session's events to the application over SSE (server-sent events), which removes the timer. A session is one run of an agent that already exists. In the Anthropic Java SDK, the streaming call sits under `client.beta()` and is opened in a try-with-resources block:

```java
try (var stream = client.beta().sessions().events().streamStreaming(session.id())) {
    // send the show-notes request here, then read events
}
```

The call takes the session's ID. Only events that occur after the stream opens are delivered, so the request belongs inside the block. Reading it with `for (var event : stream)` needs Java SDK 3.3.0 or later.